**Content blocks as the carrier for images in the Claude API**

Content blocks are how a Claude API user message holds more than a string. For vision, `content` becomes a list containing an `{"type": "image", "source": {...}}` block and a `{"type": "text", "text": ...}` block. The `source` object supplies the picture. The request goes through the ordinary `client.messages.create` method of the Python SDK.

```python
response = client.messages.create(
    model="claude-opus-5-6",
    max_tokens=16000,
    messages=[{
        "role": "user",
        "content": [
            {"type": "image", "source": {"type": "url", "url": "https://example.com/image.png"}},
            {"type": "text", "text": "Describe this image"}
        ]
    }]
)
```